The outreach coordinator at a natural history museum keeps a wish list of software: charts for the research staff, a game that lets visitors help with real science, and a few small utilities for the office. He assumes that an AI coding partner suits only one of these jobs and asks whether anyone has used one across such different kinds of work.

BioKEA is an example. According to the description of the Code with Claude session "Claude can code, experts still matter: building BioKEA's biodiversity stack", a scientist-founder built the company's full biodiversity discovery stack with Claude as primary coding partner. The description lists four parts:

- a sample-to-publication pipeline
- analysis dashboards
- citizen science games
- internal tools

Three of those four, the dashboards, the games and the internal tools, match the categories on his list, and Claude was the primary coding partner for all of them.